**Keeping background jobs on ordinary capacity**

Olu administers API usage for a publishing company. Editors use Claude live during the day, and a script tags old archive articles in the background. He wants the tagging script to stay on regular capacity while the editors' requests can use priority capacity.

The `service_tier` parameter of the beta Messages API determines whether a request uses priority capacity (if available) or standard capacity. Anthropic offers different levels of service for API requests, and this optional parameter takes one of two values, `"auto"` or `"standard_only"`.

For the archive script, Olu sets:

```json
{"service_tier": "standard_only"}
```

For the editors' tool, he sets:

```json
{"service_tier": "auto"}
```

Priority capacity is used only if it is available, so he shouldn't assume that every editor request will receive it.